**Q: A vendor sent over an NDA that isn't mutual, and I hear the commercial-legal plugin asks some questions before it classifies those. What should I be ready to answer?**

The nda-review skill in Anthropic's commercial-legal plugin has a three-question questionnaire for one-way NDAs:

1. Are you the only party disclosing confidential information in this relationship, with the other side sharing nothing back?
2. Is this a limited, specific disclosure, such as sharing your technology with a vendor who will work on it but won't share theirs with you?
3. Is it related to M&A, employment or investment?

A yes to the third question ends the triage. The skill tells Claude to stop and route the matter to Legal, because it covers commercial MNDAs (mutual NDAs) only.